**`/remote-control` after an account change**

`/remote-control` starts a new Remote Control session under the current claude.ai account or organization after Claude Code disconnected because the signed-in account changed. Run it in your terminal session. In VS Code, run it in a new conversation. If a "This session belongs to another account" dialog appears when you send a message, answer it in the terminal and run the command again. To go back to the earlier identity, run `/login`, sign in to the previous account or organization, and then run `/remote-control`.